**CloudFormation, Terraform, or Your own tooling**

**CloudFormation**, **Terraform**, and **Your own tooling** are the three choices in **Create in AWS**, a step of the Claude Console's **Connect storage** dialog. Each one is a way to create the AWS resources for customer-owned storage on Amazon S3, the part of Enterprise Frontier Safeguards (beta) that keeps Sealed Safety Data in a bucket in your own cloud account. Select one when you haven't yet run this step's file, then update your policies and create the bucket, its encryption key, and the roles. Anyone who has already run the file skips ahead to **Test setup**.